**Our agent on Claude Fable 5.2 keeps losing its thinking blocks because something rewrites earlier turns. What's the best evidence for tracking down the edit?**

Preserved thinking invalidates blocks that follow an edit to the system prompt, tools or earlier messages, and three sources help you find such edits. Ranked by strength of evidence, they are:

1. The Claude API's own diagnosis of the break.
2. A diff of consecutive request bodies from one conversation.
3. The code of your harness.

Do the diff and the code read first, even though they rank lower, because they show where to look before you spend money on replays. They matter again afterwards: once the API has named the shape of the break, the diff and the code are what pin it to a specific line.